From an empty folder to a running C# program that talks to Claude, there are four terminal commands and one file to edit. The commands create a console project, move into its directory, add the SDK and run the app. The file is `Program.cs`, which receives the Claude API code. The SDK package to add is simply called `Anthropic`.

```bash
dotnet new console -n ClaudeQuickstart
cd ClaudeQuickstart
dotnet add package Anthropic
# edit Program.cs, then:
dotnet run
```